**Support wants a yes/no badge for "customer has no restriction or ban from Anthropic." We're on Claude Platform on AWS. Can the user profile fields power that?**

Not dependably. A user profile, the `uprof_` record you create for each end customer, carries `enforcement_status` and `enforcement_actions`, which describe open restrictions and bans. On Claude Platform on AWS those fields don't always report actions. A profile there can display an open action, but it can equally display `unrestricted` and an empty `enforcement_actions` list while a restriction or ban is open. A green badge built on those values would sometimes be wrong, so don't let your code or your support team read them as proof that nothing is open.